Protecting the safety, welfare or rights of participants or others is the reason that an event meeting the definition of an unanticipated problem (UP) generally prompts consideration of protocol or consent changes. Other UPs may call for corrective actions at one specific study site. Reporting of UPs covers non-exempt human subjects research that HHS conducts or supports. Both points are made in 8.4.1 of FDA-Clinical-Protocol-Template.md, an asset of the clinical-trial-protocol skill in Anthropic's anthropics/healthcare repository.